**If I reuse a code execution container, does my loaded DataFrame survive, or only the files on disk?**

Created files are kept whenever you pass the container ID from a previous response. Python interpreter state, such as a DataFrame variable, persists as well only with `code_execution_20260120` or later and programmatic tool calling. Claude Haiku 4.5 accepts the newer versions but lacks both programmatic tool calling and REPL state persistence, so there they behave like `code_execution_20250825`.

This Python SDK request reuses the files from an earlier response, `response1`:

```python
client = anthropic.Anthropic()

response2 = client.messages.create(
    container=response1.container.id,
    model="claude-opus-5-6",
    max_tokens=4096,
    messages=[{"role": "user", "content": "Summarize /tmp/results.csv"}],
    tools=[{"type": "code_execution_20250825", "name": "code_execution"}],
)
```